**Footnotes for a quarterly report on claude.ai project tags**

Our team maintains tags with the project tag endpoints, a beta feature under the header `ce-project-tags-2026-10-09`. Attach these notes to the report so that readers interpret it correctly.

**Note 1: usage under upgraded projects.** An upgrade replaces a classic project with a separate project in the new projects experience, but it doesn't move earlier conversations. A chat or session that began before the upgrade goes on counting toward the classic project and whatever tags the classic project carries.

**Note 2: untagged upgraded projects.** Tags normally pass from the classic project to the upgraded one. Upgrades made on or before November 30, 2026, are the exception and might need the tags added again, so we recheck those projects before publishing.

**Note 3: rows marked "unverified."** Our check uses an Admin API key, which isn't tied to any device. When a project is protected with trusted devices, the request for its tags returns `404`, exactly as it would if the project had been deleted. A protected project still has its tags, so we don't report these rows as untagged.

**Note 4: why we can't count protected projects.** This protection, available in the new projects experience, limits use of a project to devices that people have registered as trusted. No API exposes which projects have it.

**Note 5: the setting we disabled.** **Require trusted devices** (in **Organization settings**, on the Capabilities page at claude.ai/admin-settings/capabilities, under **Remote sessions**) was on for part of the quarter. During that time, private projects created on trusted devices could start out protected. Those that did remain protected even though the setting is now off.